What wording makes sure a tool-equipped Claude request produces a text summary when its conversation is compacted? This sample does the job: "Summarize the transcript inside <summary></summary> tags. Include relevant information in the summary for continuing the task in the next context window. Do not call any tools while writing this summary; respond with text only." It suits Messages API requests that define `tools` and use threshold compaction (beta), and it goes in the `instructions` setting. That setting isn't accepted by a message thread, which rules the prompt out there.